**Planning note: estimating the work of adding tools to a Claude API service**

A user-defined tool gives Claude an action that the application carries out. The effort to add one splits into schema work, which depends on the SDK path, and wording work, which every path involves.

**Schema work.** With the Claude SDKs' Tool Runner (beta), five languages produce the tool's JSON schema from code, so no hand-written schema needs to be budgeted:

| Language | The schema comes from |
|---|---|
| Python | function signatures |
| TypeScript | Zod schemas |
| Java | annotated classes |
| Go | `jsonschema` struct tags |
| Ruby | `BaseTool` subclasses |

Time for writing the raw `name`, `description` and `input_schema` JSON belongs in the estimate in three situations. One is the manual tool-use approach, where the team does not use the runner. Another is an SDK that has no tool runner support. The last is PHP, whose `BetaRunnableTool` wraps a run closure around a schema that the developer writes.

**Wording work.** Reserve review time for three kinds of text.

- *Names.* They should be clear and descriptive, as `send_email`, `get_weather` and `search_database` are.
- *Property descriptions.* Each parameter gets one. A `location` string might read "City and state, e.g., San Francisco, CA".
- *The tool description.* Claude decides when to use a tool from this text, so it should prescribe the occasion for a call in addition to the function. "Call this when the user asks about current prices or recent events" is the pattern. On recent Opus models, which are more conservative about calling tools, trigger conditions like this give a measurable lift in the should-call rate, meaning how often the tool is called when a call is warranted.